**Our HTTP wrapper blindly resends anything that gets a 503. Safe to leave on for Claude Tag Bundle repository and plugin updates?**

Turn it off for those calls. In the Claude Tag API (beta, Claude Enterprise organizations), a `503` on a Bundle's repositories or plugins leaves the outcome open. Part or all of a repositories change might have been stored, and a plugins change might have been stored too.

Use this sequence instead:

1. Read the list again to see what was stored.
2. Decide whether you still need the change.
3. If you do, retry with exponential backoff, waiting longer between attempts.
4. Cap the number of retries, because some causes last.

Requests that create a Bundle are also excluded from the usual advice to resend unchanged after a `503`.